**Design note: trust decisions in the MCP settings of self-hosted Claude Managed Agents**

Self-hosted Claude Managed Agents, available by request through your Anthropic account team, opens its connections to Model Context Protocol (MCP) servers from inside your network. MCP servers supply agent tools, and this position lets agents use internal ones with no MCP tunnel. It also means that each entry in the settings file widens what the server can reach. Three kinds of entry each depend on trusting a different party.

**A hostname without a port relies on the people who save agents.** An entry such as `mcp.example.com` in `mcp.allowed_hostnames` leaves every port on that host open to them as a target. Writing `mcp.example.com:443` narrows the entry, which is the right form whenever the host runs other services.

**A private hostname relies on the DNS owner.** A name in `mcp.private_hostnames` can be repointed at other private addresses in your network by whoever holds its records. Use that list only for names whose records you control.

**A private IP address relies on the other allowed MCP servers.** They are able to redirect requests to an address listed in `mcp.allowed_hostnames`, so add one only when you trust them.

The defaults are restrictive, and the two checks fail differently. An unlisted host is rejected when the agent is saved, with a `400` error reading `MCP server URL host "{host}" is not allowed`. A listed name that resolves only to private addresses saves normally, but the agent's MCP tools are missing, because the server uses only public addresses by default.